Faster and cheaper conversation compaction arrived in Claude Code on March 6, 2026, because the summarizer request began to keep its images, and keeping them let the prompt cache be reused. This was part of version 2.1.70. A second improvement in that release concerned users who wanted to rename a session while Claude was still busy. Their request no longer sat silently in a queue but took effect during processing, and the command involved was `/rename`.